**Launch checklist for turning on fallback credit**

Fallback credit is a beta Claude Platform feature. A refused request returns a credit token, and a retry on another model redeems the token to avoid a second charge for caching the conversation. Four checks come before launch.

1. **Confirm the model.** The supported models are `claude-fable-5-2`, `claude-mythos-5-2`, `claude-fable-5-1`, `claude-mythos-5-1`, `claude-fable-5`, `claude-opus-5-6`, `claude-opus-5-5`, `claude-opus-5`, `claude-sonnet-5-6` and `claude-sonnet-5-5`.

2. **Confirm the platform.** Beta availability covers the Claude API, Amazon Bedrock (including bedrock-runtime), Claude Platform on AWS, Microsoft Foundry, and Claude Models on Google Cloud in both its Anthropic managed and Google managed forms. Amazon Bedrock and the Google managed offering have no workspaces, so there the token is bound to your caller identity.

3. **Put the beta on the original requests.** Send the beta header `fallback-credit-2026-07-01` with every request that might be refused. Adding it only in the retry path is too late, because a refusal includes a token only when its own request had the beta.

4. **Measure the delay between refusal and retry.** A token lasts 5 minutes. A retry sent after that pays the cache write price, so any queue, backoff or approval step between the two calls has to fit inside the window.

An application that fails check 3 never receives a token. One that fails check 4 receives tokens but lets them expire.